**The `Setup` hook event in Claude Code**

`Setup` is a hook event that Claude Code 2.1.10 added on January 17, 2026, for repository setup and maintenance operations. It could be triggered from the command line with any of three CLI flags: `--init`, `--init-only` or `--maintenance`.

```
claude --init
claude --init-only
claude --maintenance
```